Kenji runs a Model Context Protocol (MCP) server for users in Japan and Brazil. He would like its self-description to appear in Japanese, Portuguese and English, and he is about to propose a translation scheme to the MCP Server Card Working Group, which defines the Server Card document format and how clients discover it.

For now that proposal falls outside the group's charter. Internationalization of Server Card content is out of scope until an MCP-wide i18n approach is defined. The exclusion is conditional: it is tied to the absence of a protocol-wide approach to internationalization (i18n), so it is a deferral and not a permanent ban. Kenji should not expect the Server Card Working Group to set rules for localized card content ahead of that MCP-wide approach.